**Q: I thought sponsors could list a study on ClinicalTrials.gov whenever they liked, even after it finished. Does that limit what Claude's connector finds?**

That belief is wrong for interventional trials of FDA-regulated products. In the ClinicalTrials.gov registry, which Claude's ClinicalTrials.gov connector searches, all such trials must be registered before enrollment begins, per FDAAA 801. Results must be submitted within one year of study completion.

Note the scope: the registration requirement covers interventional trials of FDA-regulated products. Regulatory affairs professionals use the connector to verify trial registration compliance for those products.